**SEP-2149**

SEP-2149 is the Specification Enhancement Proposal (SEP) that adopted the group charter template of the Model Context Protocol (MCP). That template is the one that every MCP working group and interest group must follow for its charter. Changes to the template are made by a Process SEP, which is also the way the rules in "Working Groups and Interest Groups", the rules that apply to every MCP group, are changed.